**Q: I've been working through Claude Academy and keep seeing the 4D framework. How does the word-by-word generation idea tie into it?**

It ties in through Discernment. In the 4D framework, Next Token Prediction is the foundation of Discernment, according to Claude Academy's AI Capabilities and Limitations course. Next Token Prediction means that generative AI writes its answers word by word based on what tends to follow what. Once you know that an output was generated this way, you know what kind of scrutiny to apply to it. In practice, that means directing verification at the places where fabrication concentrates: names, dates, statistics, citations, URLs and quotes.